**Removing External Storage from the command line with an API key**

With an Anthropic API key and the `estrg_` ID of an External Storage, one curl command asks the Claude API to delete that storage:

```bash
curl https://api.anthropic.com/v1/organizations/external_storage/$EXTERNAL_STORAGE_ID -X DELETE -H 'anthropic-version: 2026-10-21' -H 'anthropic-beta: efs-2026-10-01' -H "Authorization: Bearer $ANTHROPIC_API_KEY"
```

`-X DELETE` sets the method, the ID ends the URL, and `efs-2026-10-01` is the beta header value. On `draining` storage, even an HTTP 400 can mean that an irreversible removal started. The command calls the beta Delete External Storage endpoint.